Between greenhouse rounds, an agronomist named Priya wants to ask follow-up questions about her crop trial from her phone. She also likes to dig through her results interactively, and she wonders which of these she can do away from her desk.

Priya uses Claude Science, a set of plugins and interactive viewers for analyzing data, searching the literature, and exploring results in a Claude chat. She added the plugins on her computer, and once they are added, Claude Science works in chats on a phone or tablet too. Her questions from the greenhouse are therefore covered.

The interactive viewers are the exception. To explore results in them, Priya opens the chat on a computer. Adding or managing plugins later also takes a computer, at claude.ai/science.